**Q: With Claude Platform on AWS, who handles my prompts and responses, and whose terms apply?**

Anthropic is the data processor for inference inputs and outputs, meaning what you send to Claude and what Claude returns. AWS has a different role: under the marketplace model, it processes billing and identity metadata.

As a customer using Claude through Claude Platform on AWS, you are subject to Anthropic's data use terms, published at https://www.anthropic.com/legal. Reaching the service through an AWS account and paying through AWS Marketplace doesn't make AWS the processor of your inference data. On Amazon Bedrock, by contrast, AWS is the inference data processor.